**Q: OpenShell quickstart for Claude Managed Agents: how does work get from Anthropic into a sandbox on my box?**

Through a poller and a per-item script. In this anthropics/claude-quickstarts demo, `start.sh` runs `ant beta:worker poll` on your machine, using the environment key, against a self-hosted environment. That environment is a work queue from which your own machines claim sessions. The script `on-work.sh` then runs once per work item. It passes the session token on stdin to `ant beta:worker run`, the worker, which runs inside that session's NVIDIA OpenShell sandbox. So the two credentials go to different places: the poller on the host uses the environment key, which never enters a sandbox, and each worker receives only its own session's token.